**`updated_fields` on `ccr_agent_proxy_profile_updated`**

`updated_fields` is an optional array of strings on the `ccr_agent_proxy_profile_updated` activity, which the Compliance API activity feed (`GET /v1/compliance/activities`) returns when a Claude Code agent proxy profile's configuration was updated. Each string is the name of a configuration field that the update included, such as `"display_name"` or `"github_installation_permissions"`. The same activity identifies the updated profile in `profile_id`.

```json
{
  "type": "ccr_agent_proxy_profile_updated",
  "profile_id": "capp_01HX...",
  "updated_fields": ["display_name", "github_installation_permissions"]
}
```

This excerpt omits the activity's other fields.